After a customer argued over an unexpected equipment charge on a past job, a roofing contractor asks how to keep surprises like that from eating his profit. He assumes the fix is a more precise pricing method.

The discovery extraction reference of the proposal-builder skill, in Anthropic's Small Business plugin, points somewhere else: a written assumption, visible to the customer, with a price attached for the contingency. Its example reads:

```
This quote assumes roof access by existing ladder. If a crane or lift is
required, add USD 1,800.
```

The reference claims that this sentence "has saved more margin than any pricing refinement," and gives its reason: it "converts a dispute into a pre-agreed line item." If a crane turns out to be needed, the customer has already seen the charge in the proposal.